**Q: My understanding is that Claude Code just errors out if the default model isn't available to me. Is that still true?**

That was the earlier behavior. Claude Code 2.1.332 (November 25, 2026) changed it for two cases: launching with `--model default`, and picking Default as your model.

```
claude --model default
```

When the default model isn't available, Claude Code moves to an older model instead of stopping with an error. One restriction applies in auto mode: there, it moves only to a model that auto mode accepts. If you still see the old error, run `claude --version` to check whether you're on a release before 2.1.332.